**I exported a JSON config from Claude Desktop on one laptop and copied it into `configLibrary` on another. Nothing changed. Shouldn't the app pick it up?**

It won't. Claude Desktop on third-party (3P) doesn't read an exported **JSON config** file from the local `configLibrary` directory, even though that directory holds JSON files of its own. Those are the saved configurations that the in-app configuration window writes, along with `_meta.json`.

To load your export on the second laptop, open the configuration window from **Developer → Configure Third-Party Inference…**, choose **Import configuration…**, and select the file.